The cold-start-interview skill, which sets up the commercial-legal plugin in anthropics/claude-for-legal, tells Claude to assume that an answer already exists somewhere. When a question concerns information that is probably written down, such as a company description, playbook, escalation matrix, style guide, handbook, jurisdiction list or matter portfolio, Claude is to prompt for a link or a paste before asking the user to type from memory. For anything longer than a sentence, the default ask is "Paste a link or a doc, or give me the short version."